**Q: Getting `Call handle error` (`-32603`) from Zoom MCP. Cause and fix?**

This error means the tool call was accepted at the protocol layer, but the Zoom MCP server failed while handling it. The troubleshooting guide in the Zoom plugin for Claude records one observed case: calling the `recordings_list` tool without its required arguments. That is a single example, so other calls may produce the same error.

To fix it, run `tools/list` and re-check the tool's required parameters against the live schema it returns. Then retry the call with the missing arguments added. For `recordings_list`, that means comparing the arguments you sent with those the current schema marks as required.